Nadia builds a tool that transcribes sales calls without appearing in the participant list. Zoom has notified her server that streaming started, and she wants to know what to connect first.

The RTMS (Real-Time Media Streams) bot example in the Zoom plugin, `partner-built/zoom-plugin` in `anthropics/knowledge-work-plugins`, sets the order once the `meeting.rtms_started` webhook arrives. Step 3 opens the signaling WebSocket, where the bot performs an HMAC-signed handshake. Step 4 opens the media WebSocket, where it subscribes to streams. Step 5 sets up keep-alive management. The webhook comes before all three because it carries the signaling URL, the media URL and the session key. The JavaScript uses the `ws` package for its WebSockets:

```javascript
const WebSocket = require('ws');
```

Nadia therefore finishes the signaling handshake before connecting to media.